A developer building an internal tool wants a ceiling on how much Claude writes and assumes that turning its thoroughness down will provide one.

It won't. Lydia Hallie's July 7, 2026 Claude Code article explains that effort, the setting for how much work Claude does, shapes token consumption but doesn't limit it. Effort picks how far Claude is willing to go, not how far it must go. The only hard cap in the system is `max_tokens`, which truncates a response mid-stream when hit. Hallie calls it a blunt instrument, mostly relevant to API developers.

She considers softer controls more helpful: task budgets, or asking Claude in the prompt to keep it brief. These serve as guidance the model is trained to follow rather than a wall it runs into, so it looks to conclude its tasks when it nears the limit.